**Budget can't cover the full grid of combinations by configurations in our Claude API latency search. Which changes survive the trim?**

Keep the changes with the largest measured effects, plus any that moved the second wait, the wait tracked besides the one you are optimizing. In a measured latency search, changes are cut before configurations (the mixes of model, effort and thinking carried forward). If trimming changes still doesn't fit the budget, reduce the configurations, holding on to the best one for each of the two results: the best at no more than today's cost per task and the best within the cost limit. The money held back for the final re-run is protected, so cut the plan before cutting that.